# Troubleshooting: the Claude Enterprise parent is missing from Claude Console

**What you see.** You want to read your company's roles and groups through the Compliance API. You open Claude Console to create an Admin API key for the Claude Enterprise parent organization, and only the linked organizations are listed.

**Why it happens.** Nothing is misconfigured. A Claude Enterprise parent organization centralizes identity across its linked organizations and carries no workloads. It does not appear in Claude Console at all, which only ever shows the Claude Console organizations linked beneath it.

**What to do instead.**

1. Confirm that the Compliance API is enabled. For Claude Enterprise, the primary owner enables it, and that one action applies to every linked organization at once.
2. Ask the primary owner or an organization owner to create a Compliance Access Key in claude.ai. That key type gives full Compliance API access: the Activity Feed (the log of organization events) plus chats, files, projects, sessions, users, organization metadata, and organization settings.
3. Have the key created with the `read:compliance_org_data` scope, which covers organizations, roles, groups, and effective organization settings.

**A follow-on problem to avoid.** Reading groups does not extend to reading who is in them. Group members come under `read:compliance_user_data`, so request that scope as well if the integration needs membership.

**If your need is smaller.** The other key type for the Compliance API is a Console Admin API key, meant for Activity Feed access. It will not work for roles or groups, because directory endpoints require a scope that only a Compliance Access Key can carry.